**Q: What's the wildcard syntax for WebFetch allow rules in Claude Code? And do they affect anything besides WebFetch?**

WebFetch is the Claude Code tool that looks things up on web pages, and its permission rules come in three scopes:

| To allow | Rule |
| :- | :- |
| One domain | `WebFetch(domain:example.com)` |
| Its subdomains | `WebFetch(domain:*.example.com)` |
| Every site | `WebFetch` or `WebFetch(domain:*)` |

They can affect more than WebFetch. An allow rule that uses `domain:` also lets sandboxed Bash commands, meaning shell commands that run inside Claude Code's sandbox, reach that domain. The exception is when a setting makes sandboxing ignore the rule, such as the managed `allowManagedDomainsOnly` key. Put the rule in the `allow` list under `permissions` in a settings file.